**Security types are not sleeves in portfolio-rebalance-review**

The portfolio-rebalance-review skill in Anthropic's Claude for Financial Advisors plugin forbids mapping a custodian's broad security type to an asset-class sleeve. Sleeves, the allocation buckets used to measure drift, come from the investment policy statement (IPS), the model or the advisor. If the custodian alone supplies data and no IPS or sleeve mapping is on file, the skill's data-sanity gate returns `BLOCKING` for missing sleeve tags, and the skill calls that the gate working correctly. Claude then asks for the target allocation and a sleeve mapping, or the IPS, and computes no drift until the mapping or IPS arrives, not even a what-if.